A `for` loop that calls the Claude API and runs tools needs an exit condition. In the Anthropic Go SDK, the response's `StopReason` field provides it. First, the loop re-sends on `anthropic.StopReasonPauseTurn`, which signals that a server-side tool hit its iteration limit. After that, it breaks unless the stop reason equals `anthropic.StopReasonToolUse`. Tools run only on that value, since a different stop can leave a tool call cut off.

```go
if resp.StopReason == anthropic.StopReasonPauseTurn {
    pauses++
    if pauses > 5 {
        log.Fatal("turn still paused after 5 resumes")
    }
    continue
}
pauses = 0
if resp.StopReason != anthropic.StopReasonToolUse {
    break
}
```